**Getting a custom component to the agent on each runtime path**

How a custom UI component is wired into an anthropics/commerce-agents agent depends on the path in use. On the Agent SDK and MCP paths, the aim is for the executor to receive the `PresentationExtension` (the object that defines a vertical component) as `extensions`, and either subclassing the toolset or passing `executor_class=` achieves that. When working with `ShoppingAgent` or `MerchantAgent`, the developer hands the extension over as `extra_presentation_tools`, as `examples/travel/api/main.py` demonstrates.